**Q: If I put a spend cap on a group in the Claude apps gateway, each developer gets that cap individually instead of everyone drawing from one pot. Correct?**

Correct. In the Claude apps gateway, the self-hosted service that sits between Claude Code and Claude on Google Cloud, group and organization caps are per-developer defaults that each member inherits. They are not a shared pool. Administrators can set spend caps at three scopes: per user, per identity provider (IdP) group, or organization-wide. A cap can cover a day, a week or a month. A weekly cap on an IdP group, for example, becomes the default weekly cap for each developer in that group.